The marketing-proposals component is part of Proposal & eSign Proposals, a plugin by Automations.app in the Claude marketplace. As its name indicates, it writes marketing proposals. The listing says it covers paid ads, SEO, CRO, social, PR, email, copywriting and content programs, and it is one of six components included with the plugin.